Calling `getPrevious()` on an `Anthropic\Core\Exceptions\APIConnectionException` retrieves the underlying exception, which explains why the Anthropic PHP SDK's connection to the Claude API failed or timed out. The return value is `null` when there is no underlying exception, so code should check it first:

```php
try {
    $message = $client->messages->create(
        maxTokens: 1024,
        messages: [['role' => 'user', 'content' => 'Hello, Claude']],
        model: Model::CLAUDE_OPUS_5_6,
    );
} catch (\Anthropic\Core\Exceptions\APIConnectionException $e) {
    $cause = $e->getPrevious();
    if ($cause !== null) {
        var_dump($cause);
    }
}
```